Archive Federation Issuer in the Claude API can be called from curl as an empty POST:

```bash
curl https://api.anthropic.com/v1/organizations/federation_issuers/$FEDERATION_ISSUER_ID/archive \
    -X POST \
    -H 'Content-Length: 0' \
    -H 'anthropic-version: 2026-10-21' \
    -H "Authorization: Bearer $ANTHROPIC_API_KEY"
```

Despite the variable name `$ANTHROPIC_API_KEY`, the bearer credential must be an OAuth access token with the `org:admin` scope. Admin API keys are not accepted. `$FEDERATION_ISSUER_ID` holds the ID of the issuer being archived.